# How to delete an RBAC Group with the Claude API

A Claude Enterprise organization can remove one of its RBAC (role-based access control) Groups with a single HTTP request to the Delete RBAC Group endpoint. The RBAC Groups API is offered to Claude Enterprise organizations only. A group provisioned by an identity provider, which has the source type `"scim"`, cannot be deleted through the API while a directory is connected.

**1. Get the group's ID.** The route is `DELETE /v1/organizations/rbac_groups/{rbac_group_id}`. Its one path parameter, `rbac_group_id`, is a string that holds the ID of the group to delete. Store it in the shell variable `RBAC_GROUP_ID`, and store the API key in `ANTHROPIC_API_KEY`.

**2. Send the request.**

```bash
curl https://api.anthropic.com/v1/organizations/rbac_groups/$RBAC_GROUP_ID \
    -X DELETE \
    -H 'anthropic-version: 2026-10-21' \
    -H "Authorization: Bearer $ANTHROPIC_API_KEY"
```

The API key travels as a Bearer token in the `Authorization` header. The `anthropic-version` header is an optional string, set here to `2026-10-21`.

**3. Read the confirmation.** A successful call answers with HTTP 200 and a `DeletedRBACGroup` object:

```json
{
  "id": "rbac_group_012rppKaSVsmTo6NqRDXQXNF",
  "rbac_group_id": "rbac_group_012rppKaSVsmTo6NqRDXQXNF",
  "type": "rbac_group_deleted"
}
```

The object has three fields: `type`, `rbac_group_id` and `id`. For RBAC Groups, `type` is always `"rbac_group_deleted"`. The other two fields carry the same group ID, and `rbac_group_id` is the one to read because `id` is deprecated.